PanOS MCP, the Claude marketplace plugin for Palo Alto Networks PA-Series firewalls and Panorama, provides 117 tools across 16 modules according to its listing. The areas that the listing names are security policies, NAT, objects, VPN, logs, WildFire, GlobalProtect and decryption. That list ends with "and more", so the named areas are not the complete set.